Marking a Claude Tag Bundle as on-call, or returning it to normal, is a manual change that even an organization owner can't make while Claude Tag read-only mode is on. Placement is far looser for two kinds of Bundle. Wherever they are attached, attaching, detaching, and deleting remain open to people for a channel's own Bundle and for the on-call Bundle. Read-only mode accompanies the Claude Tag API, which is in beta and limited to Claude Enterprise organizations.